`project_id`, `project_name` and `project_status` identify each row returned by the beta Claude API endpoint Get Project Usage (`GET /v1/organizations/analytics/projects`; Claude Enterprise, `read:analytics` scope). `project_id` is a tagged identifier such as `chan_...`. `project_name` is the name a member gave the project, and is null if the project has no name, is private, is deleted or cannot be resolved. `project_status` is `active` or `archived`, or null when deleted or unresolvable; it reflects the state now rather than on the requested day, and more values may be added.